**Q: I've built models for years and I'm skeptical of AI spreadsheet tools. What does Crunched add on top of Claude that would catch a real finance mistake?**

Crunched, an AI Excel analyst, builds financial and Excel-specific knowledge on Claude's foundation, covering Excel modeling best practices, finance methodologies and consulting frameworks. That layer includes proprietary logic and a dedicated system for detecting finance-specific errors. Anthropic's case study on Crunched says generalist Excel AI tools on the market wouldn't catch these errors, and it gives three examples: faulty logic in net working capital estimations, missing add-backs in cashflow calculations, and revenue assumptions that are mislinked across tabs.